**An empty list doesn't mean "no restriction"**

A developer for a chain of veterinary clinics wants Claude to read the booking vendor's site without naming any particular paths. Her code has nothing to put in that setting, so it sends `[]`. The response is a `400` with no error code to look up.

She is adding a domain entry, the allow or block rule in a Claude Tag Bundle, with the Claude Tag API. The API is in beta and limited to Claude Enterprise organizations. An entry's `match` object selects requests, and each list inside it must have 1 to 100 items. Both an empty `path_patterns` list and a list of 101 items fall outside that range and produce the same `400` without a code.

When adding an entry, she should omit the field entirely. A `match` field that is left out gets its default.